**`ANTHROPIC_BEDROCK_REGION_PREFIX`**

`ANTHROPIC_BEDROCK_REGION_PREFIX` is an environment variable that picks the cross-region inference profile prefix Claude Code tries first on the Amazon Bedrock Invoke API. It accepts `us`, `eu`, `apac`, `jp`, `au` and `global`, and the choice is a preference rather than a guarantee. Claude Code ignores it in two cases. In AWS GovCloud regions it always uses `us-gov.`, the only prefix that routes within the GovCloud partition. When the value isn't one of the valid ones, it falls back to the preferred prefix derived from the region.